Machine identities for an elevator-maintenance scheduler are next on an engineer's list. She tries each API key the company owns, and Terraform can't create them with any.

The Anthropic Terraform provider manages these identities on the Claude API with five organization resources:

- `anthropic_service_account`
- `anthropic_workspace_service_account`
- `anthropic_federation_issuer`
- `anthropic_federation_rule`
- `anthropic_federation_rule_workspace`

The endpoints behind them need a token with the `org:admin` OAuth scope. An Admin API key doesn't qualify, nor does a workspace-scoped Developer API key, nor a personal or service account key scoped to the organization. She can use a federation profile whose rule has `org:admin`, or a login made with `--scope org:admin`.

A few changes stay out of Terraform's reach even then. Managing a federation rule that grants `org:admin` is one example, and it has to be done in the Claude Console.